Data science teams that want Claude to help with their work on the Domino Data Lab platform can find a plugin for that purpose in the Claude marketplace. According to its listing, the support spans the full platform: workspaces and jobs, deployment of models and of apps, experiment tracking, GenAI tracing, and the Spark, Ray and Dask frameworks. The plugin is called Domino Data Lab, and its page is claude.com/marketplace/plugins/dominodatalab.